**I'm signed in to Claude Desktop already. Is that enough for the app to track my pull request's checks, or do I need something else installed?**

Signing in to Claude isn't sufficient. Monitoring a pull request from the Code tab of Claude Desktop requires the GitHub CLI, the `gh` command-line tool, and it must be both installed on your machine and authenticated. You can get it from https://cli.github.com/.

Monitoring is what puts the PR and its CI check status in the **Changes** card of the session details panel. If your session runs over SSH, also set up `git` and `gh` on the remote machine before clicking **Create PR**, since Claude pushes the branch and creates the pull request from there.